The Rule 204-2 retention period, as given in the SEC compliance checklist of Anthropic's Claude for Financial Advisors plugin, is 5 years from the end of the fiscal year of last use or dissemination. Records stay in an easily accessible place, and for the first 2 years they are kept in an appropriate office of the adviser. The checklist is a July 2026 snapshot, to be verified against current SEC guidance for high-stakes reviews.